Nothing has to be exposed to the internet when running the self-hosted sandbox that accompanies the MongoDB Atlas cookbook for Claude Managed Agents. The webhook-started providers in claude-quickstarts are triggered through a webhook, but this Docker setup has none. Its host fetches work by long-polling the environment directly, and the command that does so is `ant beta:worker poll`.